Fixing a failed control starts with learning why it failed, whether through a design gap, an execution failure, staffing, training or a system issue. Next come specific corrective actions (redesign, additional training, system enhancement, added review), a target completion date, and a person responsible for carrying out the fix. Last is a statement of how and when re-testing will confirm that the control now works. Root cause analysis, remediation plan, timeline, owner and validation are the five remediation elements that the audit-support skill in Anthropic's finance plugin sets for every identified deficiency.